An online grocer labels product listings with Claude Haiku 3.5 in two places. In late February 2026, the labeling job that calls the Claude API with `claude-3-5-haiku-20241022` returns nothing but errors, while a sister job on Amazon Bedrock runs normally. The developer suspects a bad API key.

The difference is explained by where the model was retired. On February 19, 2026, Claude Haiku 3.5 was retired on the Claude API, and requests to it there return an error. At that date it remained available on Amazon Bedrock and Google Cloud, which is why the second job kept working. The recommended upgrade is Claude Haiku 4.5, so the developer points the failing job at that model. Researchers who need the older model can request ongoing access through the External Researcher Access Program.